CoCounsel, the Thomson Reuters platform for legal and tax professionals that uses Claude in Amazon Bedrock, drew customer comments that Anthropic quotes in its guide "Building effective AI agents." Customers reported that they "can easily see it cutting the time in half, maybe even more." They described its efficiency as "staggering" and said it frees professionals to "focus on higher-level, more strategic work."